Confirming that Claude API spans arrive starts with traffic in a workspace the OpenTelemetry destination covers: a Messages API request from playground or your application, or a new Managed Agents session. Allow about a minute, then look at the destination on the Console's OpenTelemetry settings page. **Healthy** under **Delivery** is the expected status, while **Failing** reveals the most recent error on hover. Finish on the receiving side by searching your observability platform for spans whose `service.name` is `claude-platform`.